**When a Trial Ends and Whom It Studies: Sections 4.4 and 5 of the NIH/FDA Protocol Template**

The clinical-trial-protocol skill in Anthropic's anthropics/healthcare GitHub repository bundles an NIH/FDA clinical trial protocol template. It is a suggested format for NIH-funded Phase 2 and 3 trials run under an FDA Investigational New Drug (IND) or Investigational Device Exemption (IDE) application.

Section 4.4, End of Study Definition, closes the study design chapter. Its instruction reads: "A clinical trial is considered completed when participants are no longer being examined or the last participant's last study visit has occurred." The example text that follows, which writers may customize, works at two levels. One person has completed the study after finishing all of its phases, including the last visit or last scheduled procedure in the Schedule of Activities (SoA), which appears in Section 1.3. The study as a whole ends when the last SoA visit or procedure is completed in the trial globally.

Section 5, Study Population, then turns to the people being studied. Nothing is written directly beneath its heading, because the description of the population and of participant recruitment belongs in its subsections. The population should fit both the clinical trial phase and the development stage of the study intervention, meaning the drug, biologic or device under test.

The template also gives a reason for settling these questions early. Achieving clinically relevant demographic inclusion continues to be difficult in clinical trials, so the population's characteristics must be weighed during planning. The aim is a trial that can meet its objectives and yield evidence for everyone who may use the intervention, for example elderly and pediatric populations, women, and minorities.